**Q: Charge descriptors in Binder Gauntlet: which ones?**

A: The charge group in the Binder Gauntlet developability descriptors covers the isoelectric point (pI), the net charge at pH 7.4, and the fraction of charged residues, counting D, E, K and R. It also covers the largest positive surface region (K, R) and the largest negative surface region (D, E), the extreme net charge over any 10-residue window, and the longest charged run. A surface region sums the accessible surface of exposed residues of one class whose Cβ lies within 10 Å of a given exposed residue of that class, maximised over residues. The two region values therefore need a structure.